**Do I have to edit my saved workflow script whenever the list of issues changes?**

No. A saved dynamic workflow in Claude Code (a JavaScript script that orchestrates subagents) can take input through the `args` parameter, which the script reads as a global named `args`. You can supply a research question, a list of target paths, or a configuration object when you invoke it.

```text
/triage-issues [1024, 1025, 1030]
```

This command passes a JSON array of issue numbers, so the script can call array methods on `args`. If you run the workflow without input, `args` is `undefined` inside the script.